**Worked example: filling the compensation table in `/draft-offer`**

Suppose a recruiter uses `/draft-offer`, the offer letter command in Anthropic's HR plugin (`human-resources`, from `anthropics/knowledge-work-plugins`), for a Senior role that pays a base salary, equity and a target bonus but has no signing bonus. The skill's output template sets out pay in this table:

```markdown
### Compensation Package
| Component | Details |
|---|---|
| **Base Salary** | $[X]/year |
| **Equity** | [X shares/units], [vesting schedule] |
| **Signing Bonus** | $[X] (if applicable) |
| **Target Bonus** | [X]% of base (if applicable) |
| **Total First-Year Comp** | $[X] |
```

The first row takes the base salary as an annual dollar figure. The second row has two parts: a number of shares or units, and the vesting schedule.

On equity, the skill's tips ask for more than a vague mention. An offer should state the share count, the current valuation method and the vesting schedule. The table's placeholder has room for the count and the schedule, so the recruiter also has the valuation method ready for the draft.

Two rows are marked "(if applicable)". In this example the signing bonus does not apply. The target bonus does apply, and the template expresses it as a percentage of base rather than as a dollar amount.

The last row is total first-year compensation. The skill advises including total compensation in an offer, and it gives the reason directly: "Candidates compare total compensation, not just base."